Release status is the same whether you build on the Claude API or on Claude Platform on AWS: having a self-hosted sandbox worker serve custom tools (tools executed by your own code) is a beta feature on each. It belongs to Claude Managed Agents, and the beta header associated with it is `managed-agents-2026-04-01`.